**Q: Our 2025 agent config turns on two tool-related Claude API betas. Someone told me they're the same feature under two names, so can I describe them as one in our docs?**

They were separate features, and each had its own beta header. Interleaved thinking launched in beta on May 22, 2025. It let Claude think in between tool calls and was enabled with `interleaved-thinking-2025-05-14`. Fine-grained tool streaming launched in beta on June 11, 2025. It let Claude stream tool use parameters without buffering or JSON validation and was enabled with `fine-grained-tool-streaming-2025-05-14`.

The matching date suffix probably caused the mix-up, but the launches were almost three weeks apart. One beta concerned when Claude could think around tool calls, and the other concerned how tool parameters were streamed, so document them separately.